**Audit findings: a coding agent's history builder, ahead of Claude Opus 5.6**

The agent under audit calls the Messages API on Claude Sonnet 5 and rebuilds its request on each turn. Its tests pass, which says little about the move. On Claude Opus 5.6, a prefix check verifies that nothing ahead of a returned thinking block has changed, and a failure is a 400 error by default. That check doesn't run on Claude Sonnet 5 or on Claude Opus 5, 4.8, 4.7, 4.6, 4.5, or 4.1, and the same edited request might return no error on Claude Opus 5.5 or Claude Sonnet 5.5.

**Finding 1: blank blocks are filtered out.** The builder discards any content block that has no text. Claude Opus 5.6 needs every thinking block returned in its original position. Empty blocks count, and so do progress updates, the `thinking` blocks that hold text between tool calls. Remove the filter.

**Finding 2: the `system` prompt is rewritten when the task phase changes.** Leave the prompt alone and, on a supported platform, append a `role: "system"` message with the new instructions. Timing matters here: Claude Sonnet 5 doesn't support these messages, nor do Claude Opus 4.7, 4.6, 4.5, and 4.1. Ship this change in the same release as the model switch.

**Finding 3: the `tools` array shrinks after planning ends.** Add or remove tools in a system message instead. This pattern is in beta and requires the beta header for the platform in use.

The fixes for findings 2 and 3 also keep the agent's prompt cache hits.